Instructions known before a Claude conversation starts and instructions that emerge later belong in different places in a Messages API request. The first kind should sit in the stable prefix, ahead of all messages, so that subsequent turns hit the prompt cache. Rewriting that opening text to fit the second kind would invalidate the cache for everything after it. Late instructions can therefore go in a mid-conversation system message (a `role: "system"` entry appended to `messages`, on models that support it), while the unchanging ones stay in the top-level `system` field.